A developer who automates price checks is writing the shutdown code for the class that connects Claude to his browser. His first draft disconnects the browser immediately, even though a click or a page load may still be under way.

In the Anthropic Python SDK's beta browser toolset (`browser_toolset_20260801`), the driver subclasses `BetaAbstractBrowserToolset20260801`, and the base class's `close()` waits for calls in flight. The driver's own `close()` should therefore call `super().close()` first and close the backend only afterwards:

```py
def close(self) -> None:
    super().close()  # first: it waits for calls in flight
    self.backend.close()
```

The backend is whatever reaches his browser, such as a DevTools client or a hosted browser's API. With this order, running actions finish while the browser is still there. The SDK's tool runner never closes the browser, so closing it remains his responsibility.